The technical lead of a scheduling startup has to choose between two models for agents that run all day. She would like to know how another company running agents in production made a similar choice.

Zingage, whose AI agent platform automates the back office of home care agencies, faced that decision. Anthropic's case study reports that Zingage evaluated both Claude Sonnet 4.5 and Claude Opus 4.5. It found that Sonnet offered the best balance of cost, quality and latency (response delay) for the majority of its workflows. The finding is Zingage's own, it weighs three factors together, and it covers most of the company's workflows, not all of them. For the lead, the usable part is the method: Zingage evaluated both models and judged them against its own workflows.